Skills and hooks in Claude Code that were built to compensate for a limitation, whether in the model's reasoning or in Claude Code's own tooling, become overhead once that limitation is gone, according to Anthropic. One example is a hook that intercepted file writes to enforce `p4 edit` in a Perforce codebase; it became redundant when Claude Code added native Perforce mode. Anthropic advises a meaningful configuration review every three to six months, and another whenever performance feels like it has plateaued after major model releases.